**How an agent keeps skill instructions through pruning**

To preserve an Agent Skill's instructions while older messages are truncated or summarized, an agent needs a way to tell which content belongs to a skill. One common method marks the output of the skill tool so the pruning algorithm passes over it, which is flagging it as protected. Another looks for the tags that a dedicated activation tool placed around the skill and keeps what they enclose. Those are the structured tags, such as `<skill_content>`, from the technique called structured wrapping.